CMEK, short for customer-managed encryption keys, rules out structured outputs on Claude Fable 5.2 and Claude Mythos 5.2. Within an organization that has CMEK, both parts of the feature are unavailable: strict tool use, which is requested with `strict: true`, and JSON outputs, which are requested with `output_config.format`. Claude Fable 5.1 carries this limitation too. Requests in such an organization should drop both settings, and the application should check the model's output in its own code.